**Q: I keep seeing "PMCS" in the description of Lukka's prediction market connector for Claude. What is it, and why would I care about it when I'm browsing markets?**

PMCS stands for Prediction Market Classification System, the scheme under which Lukka Prediction Markets Data MCP classifies events. It is a hierarchy with five levels. Category sits at the top, followed by supersector, macrosector and midsector, with subsector at the bottom. The benefit, according to the connector's Claude marketplace listing, is that you can navigate by subject matter rather than by venue-specific tags. That matters because the connector draws on several venues, including Kalshi and Polymarket, and PMCS lets you browse their events without depending on each platform's own labels.